**`ant beta:agents create` followed by `ant apply`**

`ant beta:agents create` provisions a Claude Managed Agents agent as a one-off, leaving you to track its ID. That agent cannot later be brought under `ant apply`, the Anthropic CLI's file-based sync (2.18.0 or later). Writing a file that describes it and applying the file creates a second agent. The limit covers any resource first made another way, including in the Console or through an SDK. Files managed by `ant apply` can still refer to such an agent by its `agent_01...` ID.